To show whether a quarter's results supported or challenged an investment case, the report goes through the thesis one pillar at a time. Every key pillar is restated after a ■ character, labeled STRENGTHENED, UNCHANGED or WEAKENED, and followed by 150-200 words tied to specific evidence from the results. This 1-2 page exercise is the Thesis Impact Assessment, found on pages 6-7 (Updated Investment Thesis) of the report-structure template in the earnings-analysis skill. The skill belongs to the earnings-reviewer agent plugin in the anthropics/financial-services repository and describes a DOCX earnings update report.